**Q: I manage history in my own client. On a Claude model with the preserved-thinking check, is any client-side shrinking of the conversation still valid?**

Two forms are. The preserved-thinking check compares the conversation as sent, and rewriting earlier turns invalidates every later thinking block, so a valid reduction must avoid replaying those blocks. One option is a compaction that replays nothing earlier: you continue from one summary message. The other is a prune, such as collapsing bulky tool results to one-line extracts, after which your client drops every later thinking block. That second route costs you the reasoning in those blocks. The Claude API's server-side context editing and compaction are the alternative, as they do not count as edits. Anthropic's Preserved thinking page lists the affected models.